# Questions and Answers: What the Productboard Connector Lets Claude Reach

*The Productboard connector, listed in the Claude marketplace, connects Claude to the Productboard product management platform.*

**How does a user ask about product data?**
In ordinary words. The connector's listing says a question put in plain language gets an answer from Claude drawn from the user's own product data in Productboard.

**Which tools retrieve, search or act on entities?**
Seven tools with the `entities_` prefix fit that description by name: `entities_get_entities`, `entities_search_entities`, `entities_hybrid_search`, `entities_get_entity_relationships`, `entities_describe_entity_hierarchy`, `entities_get_entities_guide` and `entities_entity_operations`.

**Are there tools for fields and their options?**
Yes. `entities_list_entity_field_names` is named for listing field names, while `entities_list_field_options` and `entities_manage_field_options` are named for listing and managing the options of a field.

**What about portals?**
One tool mentions them, `entities_list_portals`.

**Does the connector cover discussion on documents?**
Four tools concern comments and mentions. Three have "comment" in their names, `documents_create_comment`, `documents_get_comments` and `documents_reply_to_comment`, and the fourth is `documents_resolve_mention`.

**Can items be tidied up?**
The organizing tools are `documents_create_folder` for making a folder, `documents_move_item` for moving an item and `documents_rename_item` for renaming one.

**Does the listing explain each tool's parameters?**
It does not. The marketplace page gives the tool names alone, so the groupings above rest on those names.